**Your code or the SDK's? Dividing the jobs in a webhook-triggered worker**

A webhook-triggered self-hosted worker for Claude Managed Agents (beta) is partly code that you write and partly an SDK method that you call. Anthropic's Python sample splits the jobs as follows.

| Job | Owner |
| --- | --- |
| Accept the HTTP delivery and choose a response | Your handler |
| Start work on `session.status_run_started` | Your handler |
| Drain the queue and pass along each claimed item | Your handler |
| Download skills, run tool calls, post results | `handle_item()` |
| Track running tasks and cancel them at exit | Your handler |

The HTTP side is a coroutine declared as `async def handle(raw: bytes, headers: dict[str, str]) -> tuple[dict[str, str], int]`: raw body and headers in, response body and status code out.

The handoff to the SDK happens in this loop:

```python
async def run_queued_work() -> None:
    async for work in client.beta.environments.work.poller(
        environment_id=environment_id,
        environment_key=environment_key,
        block_ms=None,
        reclaim_older_than_ms=2000,
        drain=True,
        auto_stop=False,
    ):
        await client.beta.environments.work.worker(workdir="/workspace").handle_item(
            work_id=work.id,
            environment_id=environment_id,
            session_id=work.data.id,
            environment_key=environment_key,
            work_secret=work.secret,
        )
```

One call covers one item and then returns. TypeScript's `handleItem()` and Go's `HandleItem()` take on the same jobs.

Cleanup stays with you. The sample puts each task in a set named `inflight` and registers `task.add_done_callback(inflight.discard)`. Its `shutdown()` coroutine calls `task.cancel()` on whatever remains and awaits `asyncio.gather(*inflight, return_exceptions=True)`, which lets an unfinished item upload changed memory files and remove its store directories before exit.